# The Bash sandbox in Claude Code

Claude Code can isolate the Bash commands it runs from the filesystem and the network. This sandbox is available on macOS, Linux and WSL2, and its settings live under the `sandbox` key. The switch that turns Bash sandboxing on is `sandbox.enabled`. Both keys may appear in any of the four settings files: user (`~/.claude/settings.json`), project (`.claude/settings.json`), local (`.claude/settings.local.json`) or managed (deployed by an organization).

Two further keys, also valid in any file, govern how commands move through the sandbox. `sandbox.autoAllowBashIfSandboxed` lets sandboxed commands run without a permission prompt. `sandbox.allowUnsandboxedCommands` decides what follows when the sandbox blocks a command: Claude is either allowed to retry it outside the sandbox or forbidden from doing so.

A narrower group grants sandboxed commands extra abilities, each tied to a platform. These three keys can be set in user or managed settings only, never in project or local files.

| Key | What sandboxed commands may do | Platform |
| :- | :- | :- |
| `sandbox.allowAppleEvents` | Send Apple Events | macOS |
| `sandbox.allowNewRepositories` | Clone or create Git repositories in the working directory | macOS |
| `sandbox.allowNestedUserNamespaces` | Create user namespaces | Linux and WSL2 |

Two keys adapt the sandbox to unusual installations. If the bubblewrap binary sits outside `PATH`, `sandbox.bwrapPath` points the sandbox at it, and only managed settings can hold that key. To run the Linux sandbox inside an unprivileged container, there is `sandbox.enableWeakerNestedSandbox`, which any settings file can hold.